**`https://zoom.us/oauth/token` under PKCE**

`https://zoom.us/oauth/token` is where a Zoom app trades an authorization code for tokens. In the PKCE (Proof Key for Code Exchange) example from the Zoom plugin in Anthropic's knowledge-work-plugins repository, the callback handler reads `code` from the query, retrieves the stored `code_verifier` (the random secret the app generated earlier), and POSTs a form-encoded body with four fields. Including the original verifier proves that the app possesses it.

```javascript
const { code } = req.query;
const code_verifier = req.session.pkce_verifier;

qs.stringify({
  grant_type: 'authorization_code',
  code: code,
  redirect_uri: process.env.ZOOM_REDIRECT_URL,
  code_verifier: code_verifier
})
```